**`get_quote` as a first and only tool**

`get_quote` is where tool use starts in the car insurance chatbot from Anthropic's customer support agent guide. It is a client-side tool, meaning that the application executes it when Claude requests it, and its job is calculating an insurance quote. The guide arrives at it by following its own first step for adding tool use to a support agent: list every external tool or API that the prompt should use. For this example, the starting list has exactly one entry.